# Worked example: sizing enterprise project management software with Claude Cowork

An analyst opens Cowork, the workspace in Claude, and sends this prompt. TAM, SAM and SOM stand for the total addressable, serviceable addressable and serviceable obtainable market.

```text
I need a market sizing analysis for the enterprise project management
software space in North America.

Include TAM/SAM/SOM calculations with your methodology, key market drivers
and growth projections, competitive landscape overview, and investment
implications.

Output as:
- Executive PowerPoint (10-12 slides)
- Excel workbook with detailed calculations
- Markdown source document with all citations

Source all claims.
```

Claude researches the market, applies the TAM/SAM/SOM framework and creates three coordinated files. In this illustrative run they are:

- `Enterprise_PM_Market_Sizing.pptx`, which reports a TAM of $12.4B (2024) growing 11.2% annually, a SAM of $4.8B for the enterprise segment and a SOM of $720M
- `PM_Market_Calculations.xlsx`, which holds every calculation and its methodology
- `Market_Sizing_Sources.md`, which cites each data point

These figures show the shape of the output and are not numbers to reuse. Before presenting, the analyst triangulates: the bottom-up calculations in the workbook are compared with analyst reports. Claude surfaces the data, and interpreting it remains the analyst's job.

The conversation can then narrow to a vertical, a company size or a geographic sub-market. The analyst chooses company size:

```text
Drill into the mid-market segment (100-500 employees). What's the specific
opportunity there and who's winning that space?
```